# Terminal or VS Code: where to look at Claude Code plan usage

Subscribers on Pro, Max, Ultra, Team, or Enterprise can see what counts against their plan limits in the `/usage` command at the Claude Code prompt or in the Account & usage dialog of the Claude Code VS Code extension. The two views differ in content.

| What you want | `/usage` | VS Code extension |
| :- | :- | :- |
| Attribution shares (skills, subagents, plugins, MCP servers) | Yes | Yes |
| Recommendations (suggested changes) | Yes | Yes |
| Loops rows | Yes, v2.1.242 or later | No |
| Change the time window | `d` for 24 hours, `w` for 7 days | Day and Week toggle |

**Either view works** when the question is which skill or MCP server takes the largest share, or what to change.

**Use `/usage` when you suspect a recurring task.** Its Loops part lists the heaviest `/loop` or other session-scoped scheduled tasks that recently ran in terminal sessions, sorted by total tokens, with a count of those not listed. A row tells you the firing frequency, how many runs occurred, tokens in total and per run, and when the task last ran. Claude Code keys a row by the task's prompt, so stopping a loop and creating it again with the same prompt keeps it as one row instead of producing two.

**Don't treat the breakdown as an account-wide total.** Its numbers are approximate and come from session history stored locally on the machine you are using. If you also work on a second laptop or on claude.ai, that usage is missing from the breakdown.